To make an email template more accessible, the Email Template Design – Automations.app plugin in the Claude marketplace offers a dedicated skill. As the listing describes it, the work takes in alt text, contrast and dark mode, along with headings, a logical reading order, and links and buttons that are usable. That skill is named `accessible-email-template`.